`autoUpdatesChannel` and `cleanupPeriodDays` are two keys in Claude Code's `settings.json`. With `autoUpdatesChannel` set to `"stable"`, Claude Code takes its updates from the stable channel. `cleanupPeriodDays` is a number of days: at `20`, session transcripts and other local session data older than 20 days are deleted.

```json
{
  "autoUpdatesChannel": "stable",
  "cleanupPeriodDays": 20
}
```